**Preserved thinking and interleaved thinking are different features**

Preserved thinking concerns thinking blocks, which hold Claude's reasoning, from earlier turns of a conversation. Claude uses them only if the current model can read them and nothing before them has changed, meaning the system prompt, the tools and the earlier messages. Interleaved thinking concerns timing within tool use: Claude thinks between tool calls, about each result, before it acts. Both are listed under thinking among the Claude Platform features.